**Q: How does the marketing plugin's `/performance-report` skill say I should choose and arrange the metrics on a dashboard?**

The performance-report skill in Anthropic's marketing plugin gives several dashboard design principles on this. Put first the metrics that map to business objectives, and avoid leading with vanity metrics. Show how numbers move over time instead of offering only point-in-time snapshots. Give each metric comparison context, meaning the prior period, the target and a benchmark. Finally, group the metrics either by funnel stage or by the business question they answer. Applied to conversion rate, for example, the dashboard would show its trend alongside last period's value, the target and a benchmark.